An administrator who manages Claude Code for a data team kept hearing that sessions stopped to ask for approval after a handful of refusals. She went looking for a setting to raise the limit to something like 10 in a row.

No such setting exists. In Claude Code's auto mode, where a classifier model reviews Claude's actions, the repeated-block thresholds are fixed: 3 blocks in a row, or 20 blocks total. Reaching either one pauses auto mode and brings back the permission prompt. When Claude Code asks for approval because the total reached 20, it resets that count, so the total starts over afterward.

What she can change is how often blocks happen. Repeated blocks usually mean the classifier lacks context about the team's infrastructure, and an administrator can add trusted repos, buckets, and services through the `autoMode.environment` setting.